To administer an organization of claude.ai users from code, a company on Claude Enterprise gives its script a key. Which APIs the script can use for managing the Claude Enterprise organization depends on the scopes of that key, so the scopes need to cover the APIs for the job. The key in question is an Enterprise Admin API key.